**What does a best-effort retry cost from inside the sandbox?** I'm estimating spend. Our code retries Messages API requests with a fallback credit in best-effort mode, from a `limited` cloud sandbox on Claude Managed Agents (beta). I assumed a failed redemption would always surface as an error we could count.

**Answer:** That assumption doesn't hold in best-effort mode. There, the Claude API does not return the 400 containing `cannot be redeemed from a sandbox with restricted network access; retry without it`, so a counter keyed on that error sees nothing. As for cost, a retry without an appended assistant message runs at the normal price, and your estimate should treat those retries that way. The general fix for a Messages API request that can't redeem a fallback credit in a `limited` sandbox is moving the call outside it.